Mei works on three features at once, each in its own git worktree, a separate working folder checked out from the same repository. She remembers approving her test command with "always allow" in one worktree and then being asked again in the next. Her workaround was a note listing the approvals she had to repeat.

Updating Claude Code makes the note unnecessary. Version 2.1.211, dated July 15, 2026, changed "always allow" permission rules to save at the repository root. As a result, an approval granted inside a git worktree persists across sessions and across worktrees.

Mei runs `claude --version`, sees that she is on 2.1.211 or later, and chooses "always allow" once. She also reads the prompt more carefully now, since the rule she grants is no longer confined to the worktree where she granted it.